After an acquisition, a hotel housekeeping app that calls Claude through Microsoft Foundry is merging with one built on Google Cloud, and the lead developer wants to measure Claude's token spending on both before consolidating. Comparing effort levels, meaning one prompt sent at each level of the setting that controls how many tokens Claude spends, is marked stable on both sides. The stable platforms are the Claude API, Amazon Bedrock, Amazon Bedrock (bedrock-runtime), Claude Platform on AWS, Claude Models on Google Cloud (Anthropic managed), Claude Models on Google Cloud (Google managed) and Microsoft Foundry. Anthropic also marks it as eligible for ZDR, with restrictions that apply to Covered Models. The developer can run real housekeeping requests through each app's platform, removing any level that the model in use lacks.